While adding login with Claude accounts to a property-listing site, a developer reuses a helper from another OAuth integration. The helper packs the app's ID and secret into a username-and-password header, which is HTTP Basic authentication.

Signing in with Claude (beta) doesn't support HTTP Basic authentication. A confidential client, meaning an app whose back end authenticates it, sends its secret in the request body in a field named `client_secret`.

That field takes the place of two others, `client_assertion_type` and `client_assertion`, which belong to the signed-JWT method. So the developer removes the Basic header from the helper, adds `client_secret` to the body with the value created on the app's **Client authentication** tab in the Claude Console, and leaves out both assertion fields.